A technical writer built a reusable instruction that checks terminology, and she normally hands it one chapter at a time. One afternoon she passed in an entire exported manual set as its argument, and Claude Code refused it with this error:

```
This skill, command or hook and the arguments filled into it add up to more than 4,000,000 characters
```

Her reusable instruction is a skill. In Claude Code, a skill, command or hook together with the arguments filled into it is limited to 4,000,000 characters. The limit covers the combined total, so a short skill can still exceed it when its arguments are very large. Her skill is brief and the exported manuals supply nearly all of the characters. She splits the export into parts and runs the skill on each, keeping skill text plus arguments within 4,000,000 characters every time.